Each everyday task in a Zoom Video SDK app for Windows leads to a particular interface, and the Zoom plugin's navigation guide (knowledge-work-plugins) pairs them. Starting your camera, muting a user, sending chat and starting a screen share all begin at the root object; subscribing to video and pulling raw YUV frames begin at a user object.

```
Start your camera     IZoomVideoSDK → IZoomVideoSDKVideoHelper
Mute a user           IZoomVideoSDK → IZoomVideoSDKAudioHelper
Send chat message     IZoomVideoSDK → IZoomVideoSDKChatHelper
Start screen share    IZoomVideoSDK → IZoomVideoSDKShareHelper
Subscribe to video    IZoomVideoSDKUser → IZoomVideoSDKCanvas
Get raw YUV frames    IZoomVideoSDKUser → IZoomVideoSDKRawDataPipe
```